**Starting a new Fable 5.2 project: fallbacks now or later?**

*Is the fallback option worth adding on day one, and how much code is it?*

Include it by default. Refusal fallbacks let the Messages API re-run a request on another model when safety classifiers decline it on Claude Fable 5.2, and opting in takes two additions. One is a beta header:

```bash
-H "anthropic-beta: server-side-fallback-2026-07-01"
```

The other is a body field that names the backup model:

```json
"fallbacks": [{"model": "claude-opus-4-8"}]
```

Check where your traffic runs first. The Batches API rejects `fallbacks`, the parameter is unavailable on Amazon Bedrock, Vertex AI and Microsoft Foundry, and it isn't listed for Claude Platform on AWS.